The instrument-data-to-allotrope skill, part of Anthropic's Bio-Research plugin, lists four native allotropy parsers under ELISA/immunoassay and gives the Vendor enum value for each. Two appear only in this category: MSD Discovery Workbench (`MSD_WORKBENCH`, .txt) and MSD Methodical Mind (`METHODICAL_MIND`, .xlsx). The other two are also in the skill's plate reader list: Molecular Devices SoftMax Pro (`MOLDEV_SOFTMAX_PRO`, .txt) and BMG MARS (`BMG_MARS`, .csv and .txt).